**Worked example: drafting a nonprofit's AI use policy with Claude**

Dana holds the Owner role on the Claude Team account of a 30-person nonprofit. She has collected anonymous staff answers to three questions: what people already use AI for, what they would use it for if they knew it was OK, and which types of data they want to use with it.

With fewer than 50 staff, her organization probably needs only one page, so she starts from Anthropic's AI use policy template. A Google Docs version exists for people who have no Claude account yet. A larger organization would usually begin with one of the two fuller downloadable templates (NTEN's and ANB Advisory Group's) in NTEN's AI for nonprofits resource hub.

She opens the organization's Claude account, pastes in the answers, and asks for three things:

1. Short lists of encouraged, ask-first and not-permitted uses, in staff's own language where possible.
2. A suggestion of which connectors (links to systems such as Google Drive or Salesforce) to approve first and which to hold.
3. A three-sentence "you said, we decided" paragraph showing staff how their input shaped the policy.

Before any of the output enters the policy, Dana reviews it with the executive director, who will sign it.

Two blanks are filled by looking at settings. Under Organization settings > Members she sees who holds each role and confirms there are only two Owners, which fits Anthropic's advice for nonprofits to keep the role to one or two named people and make one of them the policy owner. Under Organization settings > Data and privacy she checks Rate chats, the setting that turns user feedback on or off, chooses a position, and records that choice in the policy.